A designer who codes thinks her company's generated invoices look flat. She wants a bold, colored title and a shaded band near the top of the page.

Two page methods in pdf-lib, the JavaScript library for creating and modifying PDFs, handle this. `page.drawText(text, { x, y, size, font, color })` draws styled text, and `page.drawRectangle({ x, y, width, height, color })` draws a rectangle such as a header background. Colors come from `rgb()`, imported from `'pdf-lib'`. The PDF skill reference in Anthropic's anthropics/skills repository uses both:

```javascript
page.drawText('Invoice #12345', {
    x: 50,
    y: height - 50,
    size: 18,
    font: helveticaBold,
    color: rgb(0.2, 0.2, 0.8)
});

page.drawRectangle({
    x: 40,
    y: height - 100,
    width: width - 80,
    height: 30,
    color: rgb(0.9, 0.9, 0.9)
});
```

Here `width` and `height` come from `page.getSize()`, and `helveticaBold` comes from `await pdfDoc.embedFont(StandardFonts.HelveticaBold)`.